# Handover timeline for a local MCP tunnel

The `/create-docker-mcp-tunnel` command, from the mcp-tunnels plugin in anthropics/claude-plugins-official, instructs Claude to stand up an Anthropic MCP tunnel to a private MCP server with Docker Compose. The deployment directory, called `$DIR`, defaults to `./mcp-tunnel`.

**At the end of setup.** The command tells Claude to summarize four things: the deployment directory, the routes configured, the tunnel domain and the exact URL where Claude reaches the server. It also has Claude remind the user that the tunnel token in `$DIR/.env` is a live secret, kept at chmod 600 and gitignored.

**When something fails.** Two logs are the primary diagnostics. `docker compose logs cloudflared` shows the tunnel agent's token and edge reachability, while `docker compose logs mcp-proxy` shows the proxy's config, certificate and routing problems. The command's order of inspection starts with the outbound connection, moves to the inner TLS handshake and ends with upstream routing.

**When the token is replaced.** Selecting **Rotate token** in the Claude Console invalidates the previous token immediately. The user then puts the new value in `TUNNEL_TOKEN` in `.env` and runs:

```bash
docker compose up -d cloudflared
```

Rotation is among the operational notes that Claude is told to mention briefly and not run unprompted.

**When moving beyond testing.** The stack is a local-testing setup. For a hardened deployment or one with programmatic access, the command has Claude direct the user to the "Deploy with Docker Compose" or "Deploy with Helm" guides.